**Q: Two services to upgrade to Claude Fable 5.2: one on Claude Mythos 5, one on an Opus model older than Claude Opus 5. Same thinking and `tool_choice` fixes for both?**

The Opus service needs more work. Every Claude Fable 5.2 request in the Messages API follows two rules: adaptive thinking is always on, and forced tool use isn't supported.

- **From Claude Opus 5 or any earlier Claude Opus model:** both rules are breaking changes. Remove `thinking: {"type": "disabled"}` or `{"type": "enabled"}` with `budget_tokens`, and replace `tool_choice` values of `any` or `tool` with `auto`. Each old form returns a 400 error.
- **From Claude Mythos 5 or Claude Fable 5:** only the forced tool use rule breaks code, because adaptive thinking is already always on for those two models.